**Workspace-scoped access for a workload**

Workspace-scoped access means that a Claude Managed Agents (beta) workload can authenticate to one workspace only. The preferred form is a Workload Identity Federation rule enabled solely in that workspace. Where federation is not possible, use an API key scoped to the workspace. A workload with access to several workspaces can act in any of them. Put workloads of different trust levels in separate workspaces, because a budget only caps spending and places no limit on what the agent does before reaching the cap.